`client.Beta.Sessions.Resources.List` returns the resources of a Claude Managed Agents session, such as the GitHub repositories mounted into it. In the Go SDK it takes a context, the session ID and `anthropic.BetaSessionResourceListParams`, which can be empty. The resources are in the result's `Data` field and each has an `ID`, so `listed.Data[0].ID` reads the ID of the first one.

```go
listed, err := client.Beta.Sessions.Resources.List(ctx, session.ID, anthropic.BetaSessionResourceListParams{})
if err != nil {
    panic(err)
}
repoResourceID := listed.Data[0].ID
```